To keep all the Claude Code mods you installed turned off beyond a single session, change your user settings file, `~/.claude/settings.json`. Mods are plugins that handle events from inside Claude Code. The change has side effects and limits: it also halts your custom status line and the hooks you configured in settings files, it leaves anything your organization manages running, and a project's settings file can override it. The setting is `disableAllHooks`:

```json
{
  "disableAllHooks": true
}
```